Every prompt that Dmitri writes for his Rust project ends with "and please wait longer for the compile." He would like his Claude Code cloud sessions to be patient with slow commands from the start.

He can raise the command timeouts once for the whole cloud environment. In an Anthropic-hosted environment the Bash tool's defaults apply: 2 minutes for a foreground command, and Claude can ask for up to 10 minutes. Adding `BASH_DEFAULT_TIMEOUT_MS` and `BASH_MAX_TIMEOUT_MS` to the environment's environment variables raises these timeouts for that environment's sessions. Both take milliseconds, not seconds. This entry makes 10 minutes the default:

```text
BASH_DEFAULT_TIMEOUT_MS=600000
```

Cloud sessions run on Pro, Max, Ultra, and Team plans, and for Enterprise users with a seat that includes Claude Code.